# Administrator's notes: account settings that shape server-side fallback

Server-side fallback retries a refused Claude request on another model. It is in beta (`server-side-fallback-2026-07-01`) on the Claude API and on Claude Models on Google Cloud (Anthropic managed). Some of its behavior depends on conditions outside the request body.

**Workspace boundaries.** After a fallback model answers, sticky routing sends later requests for that conversation that set `fallbacks` straight to it. Its scope is a single workspace, so a conversation that resumes in a second workspace doesn't bring the routing along. Inside the workspace, the request must still name the same model and open with the same `system`, `tools` and messages. A request that continues a message thread takes no part: it doesn't start sticky routing and doesn't use it.

**Workspace rate limits.** A limit of 0 on a fallback model blocks that model. The caller gets the previous model's refusal, later entries in `fallbacks` don't run, and `stop_details.recommended_model` is `null`. Ordinary rate limiting or overload ends in the same refusal, with one difference: `recommended_model` names the affected model. The fallback model's own 429 or 529 error isn't passed to the caller.

| Fallback to `claude-opus-4-8` | `recommended_model` |
| --- | --- |
| Rate limited or overloaded | `claude-opus-4-8` |
| Workspace limit of 0 | `null` |

**Retention and encryption.** Sticky routing relies on a stored hash of the conversation's start together with the model's ID. The conversation content isn't stored. With zero data retention (ZDR) or customer-managed encryption keys, nothing is recorded at all, which means that such requests never get sticky routing.